**Q: Our custom inference headers stopped being sent after a Claude Desktop update. The config uses `inferenceGatewayHeaders`.**

That name is gone. For third-party (3P) deployments, v2.37337.1 (2026-10-13) removed three former key names as a breaking change. Each became an unrecognized key, with no deprecation notice:

- `inferenceGatewayHeaders`: no custom inference headers are sent. Use `inferenceCustomHeaders`.
- `enduserAttribution`: end-user attribution is on, except in the Windows registry, where names ignore case and the old spelling still works. Use `endUserAttribution`.
- `trustBootstrapLocalExec`: a `bootstrapUrl` set by device management (on Windows, machine policy only) is trusted without asking each user. Use `trustBootstrapDelivery`.

Check your configuration for all three names.